**Keeping a memory export complete and in your own words**

A full export for Claude's experimental memory import should leave nothing summarized, grouped or dropped, and should end with the old AI service stating whether any entries remain. It should keep your wording where possible and span your response rules (tone, format, style, "always do X," "never do Y"), your name, location, job, family and interests, your projects, goals and recurring topics, the tools, languages and frameworks you use, the preferences and corrections you gave, and whatever else was stored. All of these requirements are written into Anthropic's recommended memory export prompt.